**Q: I've already got my PNG encoded into a variable called `image_data`. Could someone show the whole request that asks Claude Opus 5.6 about it?**

Here is a complete vision request for the Claude API Python SDK, assuming `image_data` is a base64 string and `client` is an `anthropic.Anthropic()` instance:

```python
response = client.messages.create(
    model="claude-opus-5-6",
    max_tokens=16000,
    messages=[{
        "role": "user",
        "content": [
            {
                "type": "image",
                "source": {
                    "type": "base64",
                    "media_type": "image/png",
                    "data": image_data
                }
            },
            {"type": "text", "text": "What's in this image?"}
        ]
    }]
)
```

The user message's `content` is a list of two content blocks, with the image block first and the question second. To read the reply, loop over `response.content` and check that `block.type == "text"` before accessing `block.text`, since the list can contain other block types.